Retry logic that fires only when the final content block is a `tool_use` block has a blind spot in the Claude Messages API. A call that was interrupted by the token limit can be left out of the response completely, and then there is no incomplete block to find. This happens with strict tools. For those requests, send the request again with a larger `max_tokens` whenever `stop_reason` is `"max_tokens"`, whatever the content looks like. Requests that turn on the Resumable Messages beta handle `max_tokens` stops through that feature's procedure.